# Timeline: The Life of Claude Opus 4.5 in Five Dates

Five dates describe Claude Opus 4.5, and planning goes wrong when they are confused.

**May 2025: reliable knowledge cutoff.** This is the date through which the knowledge of Claude Opus 4.5 is most extensive and reliable.

**August 2025: training data cutoff.** Training data for Claude Opus 4.5 extends three months beyond the reliable cutoff. May remains the date to use when judging what the model knows well.

**November 24, 2025: release.** Claude Opus 4.5 launched on this day. The model is offered on six platforms: the Claude API, Amazon Bedrock (bedrock-runtime), Microsoft Foundry, Claude Platform on AWS, and both the Google managed and the Anthropic managed variants of Claude Models on Google Cloud.

**November 23, 2026: deprecation.** A deprecated model still works but is no longer recommended. Requests to Claude Opus 4.5 remain functional in this stage, and Anthropic names Claude Opus 5.6 as the replacement.

**January 22, 2027: retirement.** Any application that still calls Claude Opus 4.5 has to be moved before this day. About two months separate deprecation from retirement.

A team that switches to Claude Opus 5.6 moves the reliable knowledge cutoff forward to October 2026. Other specifications change at the same time. The context window grows fivefold, from 200K tokens to 1M. Maximum output on the synchronous Messages API goes from 64K to 128K tokens. Base prices fall by a fifth: input drops from $5 to $4 per million tokens, and output drops from $25 to $20.